An AV technician is wiring up a conference room for Agent Battle, the Minecraft workshop on Claude Managed Agents in anthropics/cwc-workshops. The host has given him the event server's address, and he needs to know which page goes on the big screen and how to check that the server is alive.

The projector gets the root path, `/`. This is the cast view, which shows the leaderboard, the bot chat and a panel explaining how to join. The liveness probe is `/healthz`.

Two other paths belong to other jobs. `/admin` is the web admin panel, where the presenter opens or closes the scoring window, resets the board and sees connected bots. `/api/*` is the leaderboard API, covering achievements, costs and narration. All of these paths are served by the same process.